Lucía's Windows app records remote guitar lessons with its own renderer. Some students' pictures come out sideways, and she needs to know how each frame's pixels are laid out.

In the Zoom Video SDK for Windows, each raw frame is a `YUVRawDataI420`, a video frame in YUV420 (I420) format. Per the Zoom plugin's Windows API reference, in a partner-built plugin in anthropics/knowledge-work-plugins, the image is split into three planes, each returned as `char*`. `GetYBuffer()` gives luminance (brightness), while `GetUBuffer()` and `GetVBuffer()` give chrominance (color). `GetStreamWidth()` and `GetStreamHeight()` report the frame size as `unsigned int`.

For the sideways pictures, Lucía should read `GetRotation()`, which returns 0, 90, 180 or 270. `GetTimeStamp()` returns the frame's timestamp as an `unsigned long long`. Reference counting on the frame object is handled by `CanAddRef()`, `AddRef()` and `Release()`.